**Can I use the group's name in a plugin installation setting?**

*Our Claude Enterprise group is called "Design." I assumed I'd pass that name when setting who can use a plugin through the Plugins API.*

Installation settings use the group's ID, which starts with `rbac_group_`. You get it from the group endpoints of user management, not from the Plugins API, whose five resources are plugins, plugin versions, installation settings, shares, and plugin marketplaces. Look up the ID for your Design group there, then use it when you set the installation setting for that group:

```
POST /v1/organizations/plugins/{plugin_id}/installation_settings/{target}
```

Installation settings apply to organization-owned plugins. As a `POST`, this call accepts an Enterprise Admin API key with the `write:plugins` scope.